**Delivering the Box client secret to every Claude Desktop device**

To hand the Box OAuth client secret to Claude Desktop in a third-party inference deployment, each device needs a script that prints the JSON object `{"clientSecret": "…"}` on stdout with no other output. Admins push the file to all devices through device management, choosing a folder that nobody except administrators can modify. In the Box entry of the Enterprise Admin Console, the file's full path goes in the field named **Client secret helper script**.